How can Python code tell that Claude completed its answer on its own? It compares the stop reason on the Messages API response with the value for natural completion. Here `response` is the object returned by `client.messages.create` in the Python SDK:

```python
if response.stop_reason == "end_turn":
    for block in response.content:
        if block.type == "text":
            print(block.text)
```

That value, `end_turn`, is the most common stop reason, and it means the output can be used. One exception applies: with async tools, it can arrive before a tool call has completed.